The week before his company's switch, a recruiter named Tom starts pasting his old Claude conversations into a document, afraid they will vanish. He has months of chats about job descriptions and several Cowork sessions, a few of which he ran locally on his office laptop.

His Claude Enterprise organization is moving to unified Claude, which brings chat and Cowork together into one experience, and he can stop copying. Old chats and Cowork sessions carry over when the organization moves. The exception concerns where a session ran: sessions that Tom ran locally stay on that computer. If he looks for one of them from his home desktop, he should go back to the office laptop where it ran.

Organizations that use zero data retention for Claude Code, the HIPAA-ready configuration, or customer-managed encryption keys can't get unified Claude yet.